**Keeping overnight rounds moving**

A developer who leaves `/claude-api hillclimb` improving a Claude-powered app overnight could return to find a round stuck on a permission prompt that no one was present to answer. Approving the exact eval runner command for the session, ahead of the first unattended round, prevents that. The approval is standing and extends to everything the command goes on to execute, which is why it covers the single runner command only. It takes the form of a session allowlist entry.